**Briefing: Permissions, Auditing and Safeguards in nCino Mortgage Admin MCP**

*Subject.* nCino Mortgage Admin MCP is a Claude marketplace plugin through which administrators manage nCino Mortgage users in conversation with Claude. This briefing collects what its marketplace listing says about access, record keeping and connection. All four points below are claims made by the listing.

*Whose permissions apply.* The listing states that every action runs against the user's existing permissions. An administrator working through the plugin therefore acts under the access that the administrator already holds.

*What gets recorded.* Every action is also written to the audit trail, according to the listing. The statement covers all actions taken through the plugin, not a selected subset.

*How destructive actions are handled.* The listing's wording is: "Destructive actions are flagged so Claude prompts for confirmation before they run." The plugin supplies the flag, and the confirmation step comes before the action executes.

*How the plugin connects and is secured.* By the listing's account, the plugin is built on the open Model Context Protocol (the MCP in its name) and needs no custom integration code to connect. The listing sums up its security in one line: "Secured with OAuth 2.0 and PKCE, permission-aware, and fully audited." The terms "permission-aware" and "fully audited" correspond to the first two points above, while OAuth 2.0 and PKCE are the security mechanisms that the listing names.